**Style guide entry: writing strict tool schemas when an application handles PHI**

*Scope.* These conventions concern tools defined with `strict: true` (strict tool use, which makes Claude's tool inputs follow the tool's `input_schema`) in applications that handle protected health information (PHI). The feature's data handling terms apply to `/v1/messages`, the Messages API endpoint. Those terms are HIPAA eligibility with no PHI permitted in JSON schema definitions, and qualified zero data retention eligibility with restrictions for Covered Models.

**Rule 1. Name properties after the kind of data.** Keys under `properties` are schema text, so they may not contain PHI. A generic name such as `departure_date` or `city` describes a field and carries nobody's information.

**Rule 2. Keep `pattern` expressions free of PHI.** A regular expression is subject to the same prohibition as a property name. Use it to describe the shape of a string, and never embed PHI in it as literal text.

**Rule 3. Keep `enum` lists free of PHI.** Allowed values are compiled along with the rest of the schema, and the API caches the result without the PHI protections that prompts and responses receive. Take particular care when code builds an `enum` from stored records.

**Rule 4. Treat `const` like `enum`.** A single fixed value sits in the cached schema just as a list of values does.

**Rule 5. Send PHI in messages only.** Prompts and responses are message content, which HIPAA safeguards cover. When Claude needs PHI to complete a task, supply it in the prompt and leave the tool definition generic.